Under the charts of her circulation report, a branch librarian would like a list of every overdue item. There are about 1,800 of them, and she asks whether they can all sit in one long scrolling list.

The build-dashboard skill, which belongs to the data plugin in Anthropic's knowledge-work-plugins repository, advises against showing that many at once. Its guidelines on DOM performance (the DOM being the set of page elements the browser holds) limit data tables to 100-200 visible rows. When a table has more rows than that, the skill calls for pagination, which splits the data into pages and renders one page at a time.

Her 1,800 items are far above the limit, so the table would be paginated. The skill's own pagination example uses a default page size of 50 rows and shows controls that tell the reader which rows are on screen.